For a real-estate listing tool, an agent produces property summary documents. The developer can already see their names and IDs in a list, yet he still needs the actual contents on disk so the app can attach them to emails.

With Claude Managed Agents and the TypeScript SDK, the Files API method `client.beta.files.download` takes a file's ID and returns a response. He reads it with `arrayBuffer()`, wraps the result in a Node `Buffer`, and writes it with `fs.writeFileSync`.

```typescript
import fs from "fs";

const outDir = `session_files/${session.id}`;
fs.mkdirSync(outDir, { recursive: true });

const files = await client.beta.files.list({
  scope_id: session.id,
  betas: ["managed-agents-2026-04-01"],
});
for (const f of files.data) {
  if (!f.downloadable) continue;
  const resp = await client.beta.files.download(f.id);
  const buffer = Buffer.from(await resp.arrayBuffer());
  fs.writeFileSync(`${outDir}/${f.id}`, buffer);
}
```

Here `session` is the agent run that wrote the documents. The local path uses `f.id`, since `f.filename` is untrusted.